**Printing both thinking and the answer from one stream**

*I've used `text_stream` in the Anthropic Python SDK for plain replies. How do I print Claude's thinking summary as well as the answer?*

Iterate over the stream's events. Keep the `content_block_delta` events, which are incremental updates to a content block, and match on the delta's type. A `thinking_delta` holds its text in `delta.thinking`, and a `text_delta` holds it in `delta.text`:

```python
client = anthropic.Anthropic()

with client.messages.stream(
    model="claude-opus-5-6",
    max_tokens=20000,
    thinking={"type": "adaptive", "display": "summarized"},
    messages=[
        {"role": "user", "content": "Plan a no-downtime move of a 2 TB orders table."}
    ],
) as stream:
    for event in stream:
        if event.type == "content_block_delta":
            delta = event.delta
            match delta.type:
                case "thinking_delta":
                    print(delta.thinking, end="", flush=True)
                case "text_delta":
                    print(delta.text, end="", flush=True)
```

The `display: "summarized"` setting matters on Claude Opus 5.6, which omits thinking text by default.